`traces.endpoint_url`, in the Anthropic Terraform provider's `anthropic_telemetry_destination` data source, is the full URL to which the API posts traces, returned exactly as it was registered. It is `null` when the destination has no such URL. In that case the API builds the address itself, taking the destination's top-level `endpoint_url` and appending `/v1/traces`.